**Claude Code organization deployment: the five decisions**

An organizational deployment of Claude Code consists of five decisions, taken in this order:

1. Choose the API provider, which sets where Claude Code authenticates and how it is billed.
2. Decide how managed settings (organization policy) reach developer devices.
3. Decide what to enforce: which tools, commands, and integrations are allowed.
4. Set up usage visibility to track spend and adoption.
5. Review data handling, meaning retention and compliance posture.

SSO, SCIM provisioning, and seat assignment are handled separately, at the Claude account level.